**Our internal notes say Opus 4.7 on Bedrock defaults to 200K in Claude Code and needs `[1m]` on the model ID. A teammate says that's wrong. Who's right?**

Your notes describe older versions. Before Claude Code v2.1.287, the Fable models and Opus 4.7 and later ran with a 200K token context window by default on the Amazon Bedrock Invoke API, and they reached the 1M window there through a `[1m]` suffix.

Your teammate is describing current behavior: those models now run with the 1M token window by default on the Invoke API and on the Mantle endpoint, without any suffix. The `[1m]` variant is still how Opus 4.6 and Sonnet 4.6 reach 1M tokens on the Invoke API.